**Prompt engineering**

Prompt engineering is the toolkit for crafting effective prompts for Claude, for example in an application built on the Claude API. Its techniques include multishot prompting and structuring a prompt with XML tags, along with many other best practices. All of them share one aim: helping Claude understand exactly what the developer is asking for and how the response should look. Measuring how well the finished prompt works is a separate practice, called prompt evaluation.